A lever that activates only once, shortly before a run finishes, showed little gain in Anthropic's triage measurement on Claude Sonnet 5 (August 19, 2026). On the 20-issue job, where the trigger was 50,000 input tokens, it came in 7% under the no-lever cost of $0.42 USD per run, short of the 10% that Anthropic requires to record a change. The long job set the trigger at 80,000 input tokens and finished 32% under its no-lever cost of $1.09 USD. Those results belong to compaction.